In Claude Code, `strictKnownMarketplaces` and `blockedMarketplaces` are managed settings used to allow or block marketplace repos. Version 2.1.223 added owner wildcard entries to both of them. A wildcard entry has the form `"owner/*"` and covers all marketplace repos under one GitHub org, so a single entry can allow or block everything that org hosts as a marketplace.